A retry loop in a wedding-planning concierge fires the same summarizing call again and again whenever nothing comes back. The calls are on-demand compaction requests to the Claude API (beta `compact-2026-09-04`), and a 200 with empty `content` and no `compaction` block means that no summary was written.

The `stop_reason` tells the app what to change. With `max_tokens`, the summary was cut off, so the resend needs more room: a larger `max_tokens`, at least 16,000. With `model_context_window_exceeded`, the summarization prompt did not fit, so the resend needs fewer messages. Those messages must still be exactly the `messages` of a request already sent, such as an earlier, shorter one.

Resending is optional. The concierge may also carry on without a summary, taking turns against the full history and dropping nothing from it.